An assistant corporate secretary is deciding whether to try a drafting tool for the company's annual board authorizations, and he wants to know exactly what he would get back.

Step 5, the output step of the `/written-consent` skill in the corporate-legal plugin of Anthropic's claude-for-legal repository, produces four items:

1. **The consent draft**, complete and ready to review and circulate.
2. **A signatory checklist**, listing who must sign, any conflict disclosures and the state-law notice rule.
3. **Review prompts**, headed "BEFORE CIRCULATING — check:", covering points such as the effective date and exhibits.
4. **A pre-execution note**, prepended to the draft and stripped before signing, which says the document is a draft for attorney review and not an executed consent.

The output is meant for an attorney to review and send through their own process, since the skill doesn't circulate the consent.